A participant who finished all seven TODOs of the Deal Desk workshop early realizes, while the research agent is busy, that he forgot to mention something, and he would also like to halt it for a moment. The Deal Desk starter README, part of Anthropic's Claude Managed Agents workshop, lists both as stretch ideas. For mid-run steering, it suggests sending a follow-up `user.message` while the agent is running and watching it incorporate the new instruction. For pausing, it notes that `sessions.events.send()` accepts `session.pause` and `session.resume` events. Both ideas rely on the same event-sending call that the app already uses for chat messages, `client.beta.sessions.events.send()`.